Staging and production for a pet-adoption site use different Claude workspaces, and the PHP code picks between two hard-coded IDs with an `if` on the hostname. The site runs on Claude Platform on AWS today and is testing Claude Models on Google Cloud (Anthropic managed).

Both Anthropic PHP SDK clients involved, each in beta, accept the workspace ID as an argument or from the environment. The argument form is the same for the two:

```php
$aws = new Anthropic\Aws\Client(workspaceId: $workspaceId);
$google = new Anthropic\GoogleCloud\Client(workspaceId: $workspaceId);
```

To drop the hostname check, the developer sets a variable per server. The names differ: `ANTHROPIC_AWS_WORKSPACE_ID` for the AWS client and `ANTHROPIC_GOOGLE_CLOUD_WORKSPACE_ID` for the Google Cloud client. The clients also require soft dependencies, `aws/aws-sdk-php` and `google/auth` respectively.